Suppose a personal task manager keeps a to-do list that Claude maintains between chats, and a new item belongs on the third line, with the existing items preserved. The memory tool on the Claude API gives Claude persistent files under `/memories`, and its `insert` command adds text at a chosen position. The application's handler receives `path`, `insert_line` and `insert_text`:

```json
{
  "command": "insert",
  "path": "/memories/todo.txt",
  "insert_line": 2,
  "insert_text": "- Review memory tool documentation\n"
}
```

The text goes after the line numbered `insert_line`, so this item follows line 2 and becomes line 3. An urgent item meant for the very top uses `insert_line` set to `0`, which inserts at the beginning of the file. On success, the recommended reply is `"The file {path} has been edited."`, here `The file /memories/todo.txt has been edited.`